Crashes, information leaks and logic flaws appeared alongside the overflows when `claude-opus-4-7` drafted a threat model for the demo file `canary.c`. Input beyond 4096 bytes was silently dropped. The path in `argv[1]` was opened without validation, so symlinks or a device node like `/dev/zero` would be accepted. A `printf("%p", p)` call disclosed a heap address useful to an attacker, and `malloc` results went unchecked, risking a NULL-dereference DoS. These four findings came from the bootstrap turn in the sample run of the Claude Cookbook vulnerability detection agent, built on the Python Claude Agent SDK and published April 22, 2026.